# Glossary for Anthropic's OffDeal case study

**OffDeal.** An AI-native investment bank located in North America. It pairs bankers with software engineers and helps founder-led businesses sell their companies.

**Target segment.** Businesses making $1 to $20 million in annual profit, to which OffDeal brings full-service M&A (mergers and acquisitions) advisory. According to the case study, no segment of the market has more deals, yet historically none has been served less.

**Buyer sourcing.** The job of picking the right 300 to 400 potential acquirers from millions of companies and tens of thousands of private equity firms. Experienced bankers typically run about 10 approaches at once, such as checking past deal activity or scanning company websites for active acquisition mandates and current portfolio investments. What one approach finds is used to sharpen another.

**Context workarounds.** Custom compaction, auto-summarization and structured note-taking, the three solutions that OffDeal was investigating when it came across an early blog post about the Claude Agent SDK.

**The codebase analogy.** CEO Ori Eldarov's reasoning on reading that post. Traversing very large codebases seemed to him a solved problem in coding, and he asked how different it really was to traverse files on different buyers.

**Built-in context management.** The Claude Agent SDK capability, including subagent orchestration and automatic compaction, that let OffDeal drop its workarounds and concentrate on banking workflows.

**Internal eval.** OffDeal's benchmark for Archie, its agent built on the Claude Agent SDK. It scores accuracy on complex, multi-part M&A queries over real production data, often 10 million to more than 100 million tokens of deal context. Actual deal outcomes and human-verified data serve as the reference for every test case.